A real-estate listings site keeps its Ruby backend on Google Cloud, and the team has chosen the Claude offering there that Google manages. The developer writing the listing-description feature wonders which class to use and what else belongs in the `Gemfile`.

That offering is Claude Models on Google Cloud (Google managed), and the Anthropic Ruby SDK supports it through `Anthropic::VertexClient`. The client requires the `googleauth` gem, so the project needs it alongside the SDK:

```bash
bundle add anthropic
bundle add googleauth
```

One similar name is worth keeping apart. `Anthropic::GoogleCloudClient` also needs `googleauth`, but it serves Claude Models on Google Cloud (Anthropic managed) and is in beta. For the Google managed platform that the listings team picked, the class is `Anthropic::VertexClient`.